A person who would like every chart and diagram from Claude to come out in pink can say so in an ordinary message: "make all my visualizations pink." Claude remembers a preference expressed this way. Telling Claude how the visuals should look is the way to personalize custom visuals, the beta feature that renders diagrams and charts inline in Claude chat and Cowork on web and desktop.